A systems administrator at a logistics company is filling in his December calendar. He knows his team has been holding on to old, inactive conversations in Claude Desktop on a third-party cloud, and he needs the exact cutoff so the change doesn't slip past the holidays.

The deadline is 12 pm PT on December 17, 2026. Any admin of Claude Desktop on a third-party cloud who uses Suspend session deletion (`sessionRetentionHold`) has to act before then, or the idle sessions the setting kept are deleted for good. Anthropic announced this in the Claude changelog on November 3, 2026. Acting means setting `chatSessionRetentionDays`, `coworkSessionRetentionDays` and `codeSessionRetentionDays` to 3,650 days, then removing `sessionRetentionHold` once devices have the new periods. He should schedule the work early enough to finish before noon Pacific that day.